**Will disabling deletions stop uploads too?**

*What are the values of `memory_sync_deletions` doing exactly? If I pick `"disabled"`, do the agent's edits still get saved?*

They do. On an `EnvironmentWorker` for self-hosted Claude Managed Agents (beta), this option (`memorySyncDeletions` in TypeScript, `MemorySyncDeletions` in Go) governs one thing: whether a file the agent deletes locally is also deleted from the memory store. Uploads and downloads work the same under every value. The default, `"enabled"` (Go: `environments.MemorySyncDeletionsEnabled`), removes the memory from the store once a later sync confirms that the file is still gone, so the deletion isn't immediate. With `"disabled"` (Go: `environments.MemorySyncDeletionsDisabled`), the worker never deletes from the store. A third value, `"log_only"`, logs deletions without making them.